**A letter to a colleague taking over Agent Skills governance on Claude Platform**

Welcome to the role. You now look after our Agent Skills, the directories (a `SKILL.md` file plus any bundled scripts or resources) that give Claude instructions for particular jobs. Here is the map I wish I had been given.

Every Skill passes through six steps, always in this order: plan, create and review, test, deploy, monitor, and iterate or deprecate. When someone asks you about a Skill, find out first which step it has reached.

Requests will arrive as finished drafts, and you will need to send people back to planning. That step asks whether a workflow is repetitive, error-prone, or dependent on specialized knowledge. You then map such workflows to the organizational roles that perform them and decide which ones are candidates for a Skill.

At create and review, expect pressure from experienced authors who want to approve their own work. Decline. Separation of duties means that whoever wrote a Skill should not review it. Approval needs a security review that follows the review checklist and an evaluation suite, and the author should have followed Skill authoring best practices.

Deployment has two halves, and people forget the second. Uploading through the Skills API (`/v1/skills`) gives the whole workspace access to the Skill. Recording it in our internal registry, with its purpose, its owner, and its version, is the other half. That registry is something we maintain ourselves, so the entry exists only if someone writes it.

I will leave testing, monitoring, and retirement for our first meeting.